Nothing appears in the terminal until the whole speech is written, and users of a command-line wedding-toast drafter assume it has frozen. The script is ordinary synchronous Python calling the Claude API. Streaming, which delivers a response in pieces as it is generated, fixes the blank wait. In the Anthropic Python SDK, the basic synchronous pattern opens `client.messages.stream(...)` in a `with` block and loops over `stream.text_stream`:

```python
with client.messages.stream(
    model="claude-opus-5-6",
    max_tokens=64000,
    messages=[{"role": "user", "content": "Write a toast for my sister's wedding"}]
) as stream:
    for text in stream.text_stream:
        print(text, end="", flush=True)
```

Each `text` value is the next piece of the reply. Printing with `end=""` keeps the pieces joined, and `flush=True` puts each one on screen immediately.